**XML tags for JSON output from Claude**

XML tags are named markers, such as `<athlete_sports>`, that a prompt tells Claude to place around each piece of JSON it writes. The Claude Cookbook recipe "Prompting Claude for JSON mode" (March 3, 2024) suggests them for more complex prompts, because tagged output is easy to collect afterward. They suit very long, complicated prompts that produce several JSON outputs, where searching the reply for "{" and "}" does not work. The technique works on every Claude model. The recipe's prompt begins like this:

```
Give me a JSON dict with the names of 5 famous athletes & their sports.
Put this dictionary in <athlete_sports> tags.
```